# Decision guide: does the Concentriq LS plugin cover your task?

The Claude marketplace listing for the Concentriq LS plugin says that Claude, once connected to Concentriq LS, can search repositories, folders, and cases, view images, create annotations, and read AI analysis results. The plugin exposes tools, meaning named operations that Claude can call. Find your task below and check it against the tool names.

**You want to browse how images are organized.** Six tools are named for folders, image sets and image set groups. For folders there are `list_folders` and `get_folder`. Image sets have `list_image_sets` and `get_image_set`, and image set groups have `list_image_set_groups` and `get_image_set_group`.

**You want to search.** Searching is the first ability that the listing describes, and it covers repositories, folders, and cases. One tool carries the word in its name, `get_search_status`.

**You want to add, review or remove annotations.** The plugin supplies `create_annotations` and `delete_annotations`, along with `list_annotations` and `get_annotation`.

**You want analysis results.** The listing describes reading AI analysis results, and the two tools named for analyses are `list_ias_analyses` and `get_ias_analysis`. Both begin with `list_` or `get_`.

**You want the user guide or your notification settings.** Two further tools are named for these, `get_user_guide_url` and `get_user_notification_settings`. The second is the only tool whose name mentions notifications, and it begins with `get_`.